**Rule for Message Batches: `max_tokens` cannot be 0**

Message Batches requests on the Claude API are rejected when they contain `max_tokens: 0`, the value that marks a prompt cache pre-warm (a call that writes the cache and generates no output). Two reasons lie behind the rule. Pre-warming is meant to lower time-to-first-token, a measure that does not apply to batch processing. In addition, an entry written while a batch runs would likely expire before the follow-up request arrives to read it.